A Claude API response with `"type": "user_profile_deleted"` confirms that an end customer's user profile was removed, and it echoes back that profile's ID. In Python, you get this response by creating a client from the Anthropic SDK and passing the stored `uprof_` ID (`profile_id` below) to the `delete` method of `client.user_profiles`. The echoed ID is available as the result's `id` attribute.

```python
client = anthropic.Anthropic()
deleted = client.user_profiles.delete(profile_id)
print(deleted.id)
```